# How to Find Your Way Around Before Modifying computer-use-best-practices

The `computer-use-best-practices` folder of the `anthropics/claude-quickstarts` repository is a reference implementation of Claude computer use that is intended to be adapted. It targets macOS only and should be run in a disposable macOS VM, since the agent has full control of the mouse, keyboard and screen.

1. **Read the settings.** Open the top-level `constants.py`, where you will find the `Config` dataclass and its `cfg` instance as well as the prompts and derived sets. For `CU_CONFIG` overrides, start from the template in `config.example.toml`.

2. **Study the tool abstractions.** In `computer_use/tools/`, the `Tool` abstract base class and `ToolCollection` are defined in `base.py`. `ToolResult` is in `result.py`, next to helper code for building image and document content blocks.

3. **Exercise tools by hand.** `dev_ui/tool_panel/` is a tool-tester built on FastAPI. It gives each tool its own form and supports click-to-coordinate.

4. **Use the other developer UIs.** `dev_ui/trajectory_viewer/` displays transcripts in Streamlit, and `dev_ui/localization_demo/` is a label-localization demo that shows the resize/rescale round-trip. All three UIs under `dev_ui/` draw their design tokens from one stylesheet, `dev_ui/assets/anthropic.css`.

5. **Run the tests.** After making a change, run the project's test suite with one command:

```bash
python -m pytest
```